Gabriel develops a desktop AI application that connects to many servers written by other people. With recently updated servers, asking for a missing document shows a tidy "not found" notice. With some older servers, the same request shows "unknown error".

The difference comes from a change in the Model Context Protocol (MCP). In specification version 2026-07-28, a server MUST answer a request for a non-existent resource (data shared under a unique URI) with the JSON-RPC error code `-32602`, Invalid Params. Earlier protocol versions used `-32002` for the same situation. For backwards compatibility, MCP clients SHOULD also accept `-32002` as a resource-not-found error.

Gabriel's application is the client here, and it recognized only the newer code. He updates its handling of resource errors so that both `-32602` and `-32002` in `error.code` lead to the "not found" notice, which covers servers built on either generation of the protocol.